**What instructions do the lead and helper agents get in the Cookbook's latency example? I need a starting point for my own.**

The Claude Cookbook's Python notebook "Multi-agent teams under latency pressure and budgets" has one system prompt per role. `LEAD_SYSTEM` says the lead can work on the task itself and can spawn up to `MAX_HELPERS` parallel helpers with `create_subagents`. It collects their reports with `wait_for_message` and redirects them with `send_message`. The lead is told to decompose the task, delegate the independent parts, check what comes back, and finish with a short final answer that states the answer on its first line.

`HELPER_SYSTEM` tells a helper to do exactly what its brief asks and to reply with the answer first, then the key evidence. That reply reaches the lead automatically, and follow-ups get the same treatment.